**Two switches to turn on in Organization settings**

Skills and code execution each have a switch in Claude.ai's Organization settings, and an Organization Owner on a Team or Enterprise plan finds them by searching for "Skills" and clicking the first result. Confirming that both are on is the step an Owner completes ahead of uploading the zip file for the Prior Auth Review sample skill, which handles initial checks on prior authorization request packets.